**Years of podcast transcripts and no deadline**

A podcast network has an archive of episode transcripts and wants a short Claude-written summary of each one. The first script loops over the files, sends one request, waits for the reply, and moves on. Nobody is watching the screen, and the producer's only concern is the bill.

Batch processing on Claude Platform suits work like this. It takes many Messages API requests together in one batch and processes them asynchronously, meaning that the script does not wait on each reply in turn. The price is half the standard price. The developer prepares one Messages API request per transcript and submits them as a batch rather than one by one. Because the processing is asynchronous, it fits the archive job better than a feature where a listener is waiting for an immediate answer.